**Deciding whether Toggl Time Tracker fits: three questions**

*Is Toggl Track where the time is kept?* Toggl Time Tracker, a plugin in the Claude marketplace, is described as tracking time and pulling reports from Toggl Track. Its stated functions are starting and stopping timers, logging hours and giving weekly summaries, so it suits someone whose hours live in Toggl Track.

*Do the tasks match what the plugin contains?* Inside the plugin is one skill, named "toggl". According to its description, it is for moments when the user wants to start a timer, stop one, log time, check what's running or look at time reports. A person whose needs fall within those requests is asking for what the skill says it handles.

*What is known about the developer?* The Claude marketplace gives Toggl Time Tracker the developer tier "Verified". The marketplace explains the label this way: "Verified plugins come from developers whose identity Anthropic has verified." A reader who wants to know that Anthropic has confirmed who built a plugin has that answer here, since what the tier describes is the developer's identity.

When the three answers line up, the listing's "Add to Claude" link is the way to add the plugin.